**Message Threads error codes arrive before the model runs**

The message threads beta on the Claude Messages API (header `message-threads-2026-08-12`) stores a conversation server-side and has five error codes: `thread_not_found` (404), and the 400s `thread_fingerprint_mismatch`, `thread_already_continued`, `thread_continue_in_flight` and `thread_unsupported_request`. Each is returned before the model runs. A request rejected with one of them therefore uses no tokens, and the thread stays unchanged, with none of the rejected request's messages appended to it.